**Q: I start Claude Code with `--restricted`. Can I still skip permission prompts, or create a cloud session from there?**

Neither works from a restricted session. Claude Code's restricted mode does not support the `bypassPermissions` permission mode, and combining them produces:

```
Error: bypassPermissions not supported in restricted mode
```

Cloud sessions are also off limits. A session started with the `--restricted` flag cannot create one, and the attempt returns:

```
Cloud sessions cannot be created from a --restricted session
```

Both messages describe limits of restricted mode itself, so repeating the same command gives the same result. To stay in restricted mode, use a permission mode other than `bypassPermissions`. To create a cloud session, do it from a Claude Code session that was started without `--restricted`.